Before archiving old project folders, Yusuf's Model Context Protocol (MCP) server should get a simple go-ahead from the user. His workaround is a form with a dummy checkbox named "confirm", which people find redundant.

Form mode elicitation, through which an MCP server asks the user something via the client, can request approval with no fields at all. The server sets `"properties": {}` in the `requestedSchema` and explains the action in `message`. In the 2026-07-28 specification the request travels inside `InputRequiredResult.inputRequests`:

```json
{
  "method": "elicitation/create",
  "params": {
    "mode": "form",
    "message": "Archive the old project folders?",
    "requestedSchema": {
      "type": "object",
      "properties": {}
    }
  }
}
```

When the user approves, the accepted response has empty content:

```json
{
  "action": "accept",
  "content": {}
}
```

Approval is not guaranteed, because MCP clients MUST offer clear decline and cancel options.